**How Claude limits a single wait**

When Claude wants to wait no more than 120 seconds for a slow custom tool's result, it can state that limit in its request. It may also leave the limit out. The Claude API takes no action on the number either way. The request reaches your tool loop in the usual form for application-run tools, with `tool_use` as the `stop_reason`. On models that support async tools, the limit is the `timeout_seconds` input of a call to the wait tool:

```json
{ "type": "tool_use", "id": "toolu_02", "name": "wait", "input": { "timeout_seconds": 120 } }
```